**Procurement asks for the price of the Claude Code Analytics API**

*I have a form with a "cost" field and a "prerequisites" field. We're a Claude Console organization on the Claude API. What goes in each?*

For cost, write that it's free: Claude Console organizations on the Claude API pay nothing for the Claude Code Analytics API, which reports daily Claude Code productivity metrics.

For prerequisites, list access to the Admin API. The Claude Code Analytics API is part of the Admin API, so your organization needs that access before it can use it. You can also note on the form that an organization admin has to create the Console Admin API key that the requests authenticate with.